**I've worked through every migration item for my model and the code looks right. Can I ship Claude Opus 5.6 straight to users?**

One step remains: test in a development environment before you switch production traffic. It applies to every starting model, whether Claude Opus 5.5, an earlier Opus model, or Claude Sonnet 5 or later. Messages API requests that work on your current model can return a 400 error on Claude Opus 5.6 if only the model ID changes, so run your requests in development to see whether anything was missed. You can also have Claude list likely breakages without touching your code:

```text
/claude-api list what breaks moving to claude-opus-5-6. Don’t edit code.
```